A product manager for a virtual events platform had one sprint to spend and wondered whether a check of attendees' equipment before each session was worth building.

The "Probe SDK Preflight Readiness Gate" use case in the Zoom plugin for Claude lists three situations that suit such a check, which runs Zoom's Probe SDK before users join or start:

- You want fewer failed joins and fewer low-quality first-minute experiences.
- You need a clear pass/warn/fail decision before launching Meeting SDK or Video SDK UX.
- You need structured diagnostics for support workflows.

The manager compared these with his own backlog. Attendees were failing to get in, the front end had no definite signal for whether to open the session, and support staff had little to go on when tickets arrived. All three situations applied to his platform.